Before any code change is committed, a mobile team lead wants the project's checks to be run. She is tired of typing the same reminder to Claude at the end of each task.

Claude Code 2.1.286 improved its commit guidance in a way that removes the reminder. When the project skills or the user skills include one named `verify`, Claude is now told to run it right before committing. Her step is to have the checks in a skill with exactly that name. It can be among the project's skills or among her own user skills, since either location counts.

There are two exceptions: docs-only commits and tests-only commits. For a commit that only edits documentation, or only touches tests, the guidance does not tell Claude to run `verify` first. A commit that changes application code falls under the guidance.